Real guard conditions reference few options, so the truth table for when a given security check runs stays small enough to evaluate in full. Options that are not simple booleans fit into the table once they are collapsed into classes that differ for security: value classes for enums, and numeric boundaries and sentinels, with zero, unlimited and empty as examples. Exhaustive evaluation of this per-enforcement-point table is part of step 4 in the configuration interaction audit, which the Claude Security plugin for Claude Code runs as stage 3 of its attack-surface-analysis skill.